An organization that is still creating user profiles on the Claude API, or still confirming that requests carry a user profile ID, doesn't have to wait to start on terms, eligibility checks and workspace splits. That work may begin early. It is the zero data retention (ZDR) step, required when the organization offers ZDR in promptable offerings on certain models to its end customers, the customers using Claude through its product or platform.